Amara, a property manager, has handed Claude Duet six jobs since breakfast. She started a paper checklist to track which ones are moving and which are stuck waiting on her.

The **Tasks** tab replaces that list. It shows what Claude Duet is working on and highlights the tasks that need your input. The main thread, the ongoing conversation with Claude Duet, stays quieter: Claude Duet posts there when a task is done or needs a decision from you.

Closing a task remains her job. Claude Duet may suggest that a task looks finished, but only you can mark it as completed. If a task is still open after such a suggestion, Amara marks it herself. Claude Duet is a research preview, offered by invitation on Pro, Max, and Ultra plans in the US, India, Indonesia, Brazil, and Japan.